**Q: Minimum requirements for Claude's make-your-own Android widgets? And does the model matter?**

Three things have to be in place on the device: Android 12 or later, the latest version of the Claude app, and Android System WebView 140 or later. The WebView version is a requirement of its own, so check it even if your Android version and the Claude app are current. Your account also needs the Pro, Max, or Ultra plan, where custom home screen widgets are in beta.

The model does matter. Claude makes the best widgets with the newest Opus or Sonnet model, so use one of those in the chat where you ask for the widget.